An engineer at a logistics firm has been scraping Claude's prose with regular expressions to work out which calculation it wants run. The patterns keep breaking.

Tool use removes the need for scraping, because Claude returns the request as a structured content block. The Claude Cookbook recipe on the Wolfram Alpha LLM API (April 3, 2024; Anthropic Python SDK, model set to `claude-haiku-5-5`) shows this block in its example output:

```
ContentBlockToolUse(id='toolu_011CkyJcwahqGaL513uFhdYJ', input={'search_query': 'square root of 1764'}, name='wolfram_alpha', type='tool_use')
```

It carries an `id` starting with `toolu_`, the tool `name`, an `input` object holding the arguments, and `type='tool_use'`. The name and input go to a dispatcher, where `wolfram_alpha_query` is the recipe's function that sends the query to Wolfram Alpha:

```python
def process_tool_call(tool_name, tool_input):
    if tool_name == "wolfram_alpha":
        return wolfram_alpha_query(tool_input["search_query"])
```